**What Tabnine does for developers, in Brandon Jung's words**

Tabnine, an AI coding assistant that uses Claude, helps developers with tasks such as debugging and making sense of API documentation. Brandon Jung, Tabnine's VP of Ecosystem, described the product this way in Anthropic's case study of the company: "Think of it as delivering the right suggestion at the right time in the right place. It can help you write, explain, and test code."